One step in a dental-scheduling company's provisioning pipeline stops and messages an admin: "Please open the Claude Console and click the test button for the new Google Cloud bucket." The pipeline sits idle until somebody responds.

That pause is avoidable. For customer-owned storage in Enterprise Frontier Safeguards (beta), where a workspace's Sealed Safety Data is kept in your own bucket, the Console's **Test setup** button and the Admin API's activate call send one and the same request. The pipeline can make the call itself, passing the `id` of the External Storage (Anthropic's record of the bucket) through the Python SDK:

```python
import anthropic

client = anthropic.Anthropic()

storage = client.beta.organization.external_storage.activate(
    "estrg_01SDCCSbTxrXDpWc1phhtcfK"
)
print(storage.status.type)
```

A status of `available` means that every check passed. Schedule the call for 10 minutes after the Terraform apply, which gives the grants time to take effect.